**`BetaGoogleManagedStorageFailedCheck`**

`BetaGoogleManagedStorageFailedCheck` is the entry type in a region's `failed_checks` array within the Google-managed data controls object (`BetaGoogleManagedDataControls`). That beta Claude API object holds a user profile's encryption key and Cloud Storage bucket settings for Claude on Google Cloud's Agent Platform. Each entry has three fields. `check` identifies the check that failed, such as `label_mismatch` or `grant_mismatch`. `message` describes what failed and, where the end customer can fix it, what to change. `role` gives the kind of access of the Anthropic account involved, or `null`.